**Allowing a whole tool, and what stays unapproved**

When an agent on the Claude Agent SDK should be able to use a tool broadly rather than for a few matching calls, the allow rule is written with no pattern at all. Most of that tool's calls are then approved automatically. Some are held back regardless, among them `Edit` or `Write` calls that touch protected paths during a local session and any action that no permission mode will auto-approve. This form is called a bare name, and in Python it looks like `allowed_tools=["Edit"]`.